Claude has asked a parcel-locker kiosk's Java backend to open a compartment, and the code now has to find out which one. The developer types `.input()` on the block, and autocomplete offers nothing.

In the Anthropic Java SDK, the non-beta `ToolUseBlock`, which carries a tool call from Claude, has no `.input()` method. `ServerToolUseBlock` lacks it as well. The arguments are read with `._input()` followed by `.convert(...)`. Passing `Map.class` yields a generic map, and passing an application class yields a typed object.

```java
record OpenLocker(String lockerId) {}

Map args = toolUse._input().convert(Map.class);
OpenLocker request = toolUse._input().convert(OpenLocker.class);
```

The typed form has a condition: the target class must be a Java record, or its fields must carry `@JsonProperty`. The kiosk's `OpenLocker` is a record, so it qualifies. These types belong to `com.anthropic.models.messages`, the package used with `client.messages()`.